**Q: Coming from hand-built orchestration code, I expect to author the pipeline myself. Where do I upload my workflow program for Claude Managed Agents?**

With dynamic workflows (beta), authoring the program isn't your job. You describe the work, and the agent that the session runs, meaning the agent on the primary thread, writes a workflow for it. That workflow is a program that runs other agents, collects each one's result, and combines the results.

The arrangement exists for tasks too large to fit in one conversation. Reviewing hundreds of documents is the typical case: you state what the review should find, and the agent writes a program that spreads the reading across other agents. You can still guide the agent on how the run should do the work.